**Anthropic Human Review after selecting an EFS bucket**

Up to 2 hours can pass before Anthropic Human Review is off for a workspace that you saved with your own bucket in the Claude Console, under the Enterprise Frontier Safeguards (EFS) beta. To verify the save, open the workspace's side panel on the Workspaces page and look for the value **My organization** in the **Case review by** field. A missing value calls for another click on **Save** on the Data retention page, whether or not you edited anything. Hold real traffic and reach your Anthropic account team if you can't save again or the value still doesn't appear.